**Controlling a browser from Claude Code**

Driving a browser straight from a Claude Code session became an option on December 17, 2025. The capability depended on a Chrome extension, available at https://claude.ai/chrome, working alongside Claude Code. Version 2.0.72 introduced it as a beta feature under the name Claude in Chrome (Beta).